Citation-based verification is a method for keeping hallucinations, meaning made-up or unsupported statements, to a minimum in text that Claude produces. The claims in an output are verified with citations, which are references to the material that backs them. On Claude Platform the method stands beside two others with the same aim: allowing uncertainty in Claude's answers and grounding responses in direct quotes.